**Q: I saw a headline about Claude Design staying "on brand." What did Anthropic actually announce?**

Anthropic's article "Claude Design now stays on brand for daily work" announced four changes to Claude Design, its tool for creating designs with Claude. Claude Design now sticks to a user's design system across projects. It works fluidly with Claude Code. It lets users edit directly on the canvas. It also connects to more of the tools people already use. The same article announced a new home for Claude Design in the sidebar of the Claude desktop app, and it linked to the product page at https://claude.com/product/design.